Which control should an administrator change when Claude Tag installs a package, opens a page, runs Git on GitHub or searches the web? In an environment hosted by Anthropic, fetch tool pages, plain HTTP and some package installs are governed by the environment's network access setting. GitHub API calls and Git operations are governed by the set of repositories Claude can use. Web search runs on Anthropic's servers, beyond any network setting. None of these is allowed or blocked by a Bundle's domain entries, the rules managed through the Claude Tag API (beta, Claude Enterprise only).